**Reference summaries, rubrics and experts as tests of readiness**

Prompts often need testing and optimization before production, and a legal summary from the Claude API can be checked in three ways. It can be compared with reference summaries, which is what ROUGE, BLEU and contextual embedding similarity do. It can be scored against a rubric by a language model, the method called LLM-based grading. Legal experts can also assess it directly, known as human evaluation. Mixing these quantitative and qualitative checks systematically, guided by success criteria the team has defined, produces an empirical evaluation.